**Suppose `user_profile_id` shows up as a number or an object in an Access Transparency event. Coerce it, ignore it, or what?**

Reject the event. In the beta transparency log, `user_profile_id` is the optional field of leaf version `0x02`, and optional fields accept only strings. A served string is copied into the leaf unchanged, and that includes the empty string. If the Activity Feed leaves the field out or serves `null`, the leaf has no such key, because an optional field is never `null` in a leaf. Every other JSON value is grounds for rejection.

```python
def add_optional(leaf: dict, event: dict, name: str) -> None:
    value = event.get(name)
    if value is None:
        return                # omitted or null: no key
    if not isinstance(value, str):
        raise ValueError(f"reject event: bad {name}")
    leaf[name] = value        # includes ""
```